"We're on AWS, so it must be Bedrock," reasons a developer adding Claude-written service summaries to a car-repair garage's PHP system. The garage's owner, however, arranged access through Claude Platform on AWS, and the developer finds nowhere obvious to put the workspace ID that came with it.

Claude Platform on AWS and Amazon Bedrock are distinct integrations in the Anthropic PHP SDK. The classes under `Anthropic\Bedrock` serve `bedrock-mantle` and `bedrock-runtime`. Claude Platform on AWS has its own class, `Anthropic\Aws\Client`, which is in beta and requires an additional package, `aws/aws-sdk-php`, as a soft dependency. With that package in the project, the client is built like this:

```php
$client = new Anthropic\Aws\Client(workspaceId: $workspaceId);
```

Setting the `ANTHROPIC_AWS_WORKSPACE_ID` environment variable is the alternative to passing `workspaceId:`.